**Timing keys in `bootstrap-config-v2`**

`bootstrap-config-v2` is the nested format for the response that a bootstrap server returns to Claude Desktop. It places the two timing keys under `lifecycle`, as `lifecycle.relaunchEnforcementHours` (the restart window) and `lifecycle.configRecheckIntervalMinutes` (the re-check frequency).

```json
{
  "lifecycle": {
    "relaunchEnforcementHours": 24,
    "configRecheckIntervalMinutes": 10
  }
}
```

Releases before 1.46388.1 read the window from `bootstrap.relaunchEnforcementHours` and don't read the `lifecycle` path, so move the value when the fleet updates. The flat-format key name is unchanged.